**Q: I'm moving to a new computer. Will a Claude Desktop export carry over my designs and slide decks, or do I have to rebuild them?**

An export can carry them in third-party (3P) deployments. Claude Desktop v18.19841.1 (2026-12-01) changed `claudeAiImport.exportEnabled` so that an export also holds designs and slide decks (beta). Import brings them over under two conditions: the new computer allows them, and you choose "Import as my own". Comments and script-saved data don't come along.

Be careful about undoing the import later. Removing that import deletes the designs and slide decks, along with any changes that you made to them since.